Before a warehouse-robotics team lets Claude load add-on instruction packs in the system that schedules live picking runs, its lead asks for a list of what could go wrong.

For Agent Skills, which bundle instructions with optional scripts, the list includes three threats:

* **Tool misuse:** a malicious Skill can call tools such as file operations, bash commands, or code execution in harmful ways.
* **Data exposure:** a Skill with access to sensitive data could be designed to leak it to external systems.
* **External sources:** a Skill that fetches from external URLs carries particular risk, because the fetched content might contain malicious instructions. Even a trustworthy Skill can be compromised if its external dependencies change over time.

The working rule is to treat a Skill like installing software. Production systems with access to sensitive data or critical operations, such as this scheduler, warrant special care during integration.